# How to Rank Members by Overage Attributed to a Skill

This procedure uses Get Skill Usage in the Claude API, `GET /v1/organizations/analytics/skills`. It needs a Claude Enterprise plan and an API key with the `read:analytics` scope.

1. **Request a date range grouped by user.** The skill name `release-notes` is a placeholder.

   ```
   GET /v1/organizations/analytics/skills?starting_date=2026-07-01&ending_date=2026-08-01&group_by[]=user_id&filter[]=skill_name:release-notes&order_by=estimated_overage_spend
   ```

   Because `estimated_overage_spend` and `attributed_list_price` can be added across days, this rollup returns each as the window's sum.

2. **Read each row in `data`.** Under `group_by[]=user_id`, `estimated_overage_spend` is that user's own attributed spend, written as a decimal string in cents for USD. A null means spend reporting is not enabled for the organization.

3. **Expect a shortfall against the ungrouped row.** Repeat the call without `group_by[]` and `filter[]`, and the same skill may show more over the same dates. Cuts exclude spend attributed to a member–skill pair that had no counted usage on that day. Both money fields behave this way.

4. **Compare with organization totals.** The field allocates each member's daily post-discount, pre-credit metered overage spend across the skills the member used. That cost basis matches the organization's spend reporting and the Cost & Usage API, so the comparison is direct. Skill rows reach those totals at most, since unattributed spend, such as a member-day with no skill invocations, is not represented.

5. **Word the result carefully.** A member at the top of the ranking ran the most overage through requests or messages that involved the skill. The figure is not what the skill added, because each request would have cost something without it. The same limit applies to `attributed_list_price`.